Time to last token, abbreviated TTLT, is a latency metric for Claude applications. It measures how long it takes until the full task is finished, including every model call and every tool run. TTLT is one of two metrics offered by the `/claude-api latency-optimize` workflow, the other being time to first output (TTFT). A whole-task measure of this kind usually matters most for a chat or agent whose user wants the finished result.